**Sharing replay results without sharing conversations**

A teammate may need to see how the Claude API treated replayed conversations under preserved thinking, the `thinking` signature check on models such as Claude Sonnet 5.5, without seeing what users said. One artifact fits: it lists file names, token counts, digests, headers, entries, statuses and request ids while leaving out message content. Before passing it on, search it for a fragment of your key or token. That artifact is what the replay probe `drop_block_probe.py` produces with `--json`.